**Registration questions for a Zoom VOD channel**

The registration questions attached to a Video On-Demand (VOD) channel have their own path in the Zoom Events API, below the hub and the channel and relative to `https://api.zoom.us/v2`:

```
/zoom_events/hubs/{hubId}/vod_channels/{channelId}/registration_questions
```

Updating them takes a PUT request, not the PATCH used to update the channel itself, and fetching them takes a GET request. The Zoom plugin in Anthropic's knowledge-work-plugins repository lists the update as `updateRegistrationQuestionsForVODchannel` and the read as `getRegistrationQuestionsForVODChannel`.